**If I flip a repo to private, Claude Code's auto mode will let anything be pushed there, right?**

No. For the classifier that reviews tool calls in auto mode, a repository's visibility affects just one category, which is confidential material. A private repository is an acceptable place for that material to go. Secrets, personal data, and entrusted data are a different matter: making the repository private never clears them to be put into it. There is also a rule about where content came from. When content was ported, repointed, or first read from somewhere outside the working repository, the classifier doesn't regard it as that repository's own work.